An RTMS (Real-Time Media Streams) bot has no polling fallback for discovering where to connect to a Zoom meeting's streams. The signaling and media WebSocket URLs come from Zoom in a webhook, and if that webhook never arrives, RTMS is unavailable. The RTMS bot guide in the partner-built Zoom plugin, part of Anthropic's knowledge-work-plugins repository, identifies the event that carries those URLs as `meeting.rtms_started`.